Priyanka, a marketing manager with a work phone and a personal phone, is signing in to Claude and waiting for a code that hasn't come. Her account uses two-step verification by text message, so she needs the six-digit code to continue.

The sign-in screen displays the last two digits of the number that was texted, which tells her which phone to look at. She should make sure that phone can receive text messages. To request another code, she clicks "Send a new code." When that option isn't on the screen, she clicks "Use a different email" or "Start again" and signs in once more. If a message appears under the code box, such as "That code didn't match. Check it and try again," she follows it. Support can't sign her in without a code.